The Public profile toggle controls whether a Claude profile is public or private. A profile starts private unless its owner makes it public. If public profiles are available for your account, click your initials or name in the lower left corner, click "Profile," select "Private" or "Public," then turn Public profile on or off. Members of a Team or Enterprise organization who don't see "Private" or "Public" click the globe icon first or switch to their personal account. Going public requires a Pro, Max, or Ultra plan and a supported region; profiles are in beta on Ultra plans.